**Parsing a role's permission list from the Claude API**

Code that reads which permissions an RBAC (role-based access control) Role grants needs three things from each successful reply: the permissions themselves, a sign of whether more results remain, and a cursor for fetching them. These arrive as the top-level JSON fields `data`, `has_more` and `next_page`, in that order of purpose. An HTTP 200 body from `GET /v1/organizations/rbac_roles/{rbac_role_id}/permissions` has this three-field shape. The endpoint is List RBAC Role Permissions, and like the rest of the RBAC Roles API it serves only Claude Enterprise organizations.